Sometimes a brand that seems to be missing from QuickDesign's Spy Brands ad library is actually there under another name or spelling. The QuickDesign skill's instruction to Claude for that situation is to carry on with the ID that already exists, without forcing a new entry and without going back to the user with another question. Claude finds that ID in stderr, where the CLI prints the existing `brandId` after `quickdesign spy add` comes back with a 409 for an already indexed Facebook page.